**Q: I inherited a script that rotates tunnel tokens through the Claude API. I assume only the read calls for tunnels are deprecated and token rotation is still current?**

A: No, rotation is deprecated too. Anthropic's reference for the Claude API's beta Organization endpoints marks every organization tunnel endpoint as Deprecated, including the read calls and the `POST` actions. The five tunnel endpoints are:

```
GET  /v1/organizations/tunnels
GET  /v1/organizations/tunnels/{tunnel_id}
POST /v1/organizations/tunnels/{tunnel_id}/archive
POST /v1/organizations/tunnels/{tunnel_id}/reveal_token
POST /v1/organizations/tunnels/{tunnel_id}/rotate_token
```

In order, these are List Tunnels, Get Tunnel, Archive Tunnel, Reveal Tunnel Token and Rotate Tunnel Token. Your script's rotation step matches the last one, so it relies on a deprecated endpoint.